# How to create a custom role in a Claude Enterprise organization

A custom role on a Claude Enterprise plan bundles feature access, admin access, connector access and model access for the groups it is assigned to. Creating one requires Owner or Primary Owner access, or a custom role with Identity & Access set to Manage.

1. Open Organization settings > Roles and click "Add role."
2. Give the role a name.
3. On the **Capabilities** tab, turn on the features the role should grant. To grant everything in one step instead, choose "All capabilities" or "All generally available."
4. On the **Permissions** tab, set admin permissions, meaning access to areas of organization settings.
5. On the **Connectors** tab, set connector permissions. A new role begins at "Needs approval" on every connector, which makes every tool available while members confirm each call. The creation flow passes through this tab so that you see the default before saving. Raise a connector to "Always allow" or lower it to "Blocked" where your plan calls for it.
6. On the **Models** tab, set model access and choose a default model for the role.
7. Click "Save," then repeat for each remaining role in your plan.

Saved changes are not always visible right away. A role change can take up to 15 minutes to take effect, and members may have to refresh their browser before the updated access appears, so allow for that delay before testing the role.